Hoping to trim the wait in a gardening advice app, a developer plans to swap in a smaller Claude model and turn down the effort level, then ship both on Friday. A few hand-tried questions about tomato blight came back sooner and read fine.

A smaller model or a lower effort level can make a Claude API application faster, but either might score lower on the project's eval, its test of answer quality. Before applying them, she should put each change's score and time beside the current setup's, measured on the same tasks in the same run. If she allows a quality drop, faster changes that score lower stay on the list and she picks what to apply. If she allows none, only changes scoring at least as well as today, within normal noise, are kept.